**Q: A colleague told me that MCP Apps is now part of core MCP and every client has to render server UIs. Can my server just assume support?**

No. SEP-1865 (created 2025-11-21) defined MCP Apps, which lets Model Context Protocol servers deliver interactive user interfaces to hosts, as an extension. It is optional and backwards-compatible. Clients and servers must explicitly negotiate it through MCP's extension capabilities mechanism, so your server should rely on UI support only when that negotiation has established it. The details are in the Capability Negotiation part of the full MCP Apps specification in the `modelcontextprotocol/ext-apps` GitHub repository. SEP-1865 itself is a historical record; the current MCP specification and changelog are authoritative.